Grant Guardian is the Patrick J. McGovern Foundation's Claude-powered tool for checking nonprofit finances before a grant is awarded. The foundation's Claude Enterprise case study reports that it eliminated hours of manual work spent transcribing and cross-checking financial documents. The study also credits the tool with consistent evaluation standards across all grant reviews and with replacing inefficient spreadsheet processes that were prone to manual error.